**`CLAUDE_CODE_ARTIFACT_PUBLISH_EDITS`**

Setting `CLAUDE_CODE_ARTIFACT_PUBLISH_EDITS` to `0` turns off one-step updates for Claude Code artifacts, the live pages a session publishes to claude.ai. A one-step update is a small change Claude makes to an artifact's file during a publish, rather than through `Edit` or `Write`. One place to set the variable is the `env` block of `~/.claude/settings.json`:

```json
{
  "env": {
    "CLAUDE_CODE_ARTIFACT_PUBLISH_EDITS": "0"
  }
}
```

A running session doesn't reread the variable, so quit Claude Code and relaunch it afterward.